A user who has already described most of an open role, and has perhaps said "send it to DocuSign" along the way, should see those details extracted and confirmed instead of being asked for them a second time. Any real gaps are meant to arrive as a single grouped message rather than as a string of separate questions. These instructions to Claude come from the role intake, the opening step of the job-post-builder skill in Anthropic's Small Business plugin.